**Q: Where do the UI pieces live in the code of Zoom's React Video SDK, and which ones are there?**

The `@zoom/videosdk-react` source keeps its React components in `src/components/`, and there are five of them:

- `VideoPlayerComponent` renders an individual participant's video stream.
- `VideoPlayerContainerComponent` is the required container that wraps video players.
- `ScreenSharePlayerComponent` renders screen share streams.
- `ScreenShareContainerComponent` is the required container for screen share players.
- `LocalScreenShareComponent` serves as the local screen share preview in the Zoom plugin's complete example.

The package's main exports are in `src/index.ts`. Custom hooks are kept apart from the components, in `src/hooks/`.